Experimental features and new model capabilities on Claude Platform can be reached before they join the standard API, by way of beta headers. Claude Managed Agents, in beta on the Claude API and on Claude Platform on AWS, is a feature that requires one. A developer who works with its agents, sessions and environments needs the exact value `managed-agents-2026-04-01`.